**Why do my account briefs from Claude Cowork read like generic company profiles?**

I ask for "a brief on this company," and the suggested openers rest on facts that have been true for years.

**Answer:** Two additions to the prompt address this. First, list the sections you want, for example what they do, what's changed, where we fit, and three openers. That gives Claude the page structure up front, so the brief reads like yours and not like a stock profile.

Second, set a time window. A phrase such as "in the last quarter" pushes the research toward recent filings, hires and news, so the openers tie to a live trigger instead of evergreen facts. Both fit in one sentence:

```
Cover what they do, what's changed in the last quarter, where we fit, and three openers for the first call.
```